An engineer at an online tutoring company has the Zoom library created and initialized on a Linux server. Now she needs her bot to enter a lesson, and she is looking for a separate call to create the room if it does not exist yet.

In the Zoom Video SDK for Linux, as the Zoom plugin's video-sdk skill in Anthropic's knowledge-work-plugins repository describes it, one method covers both cases: `joinSession()` on the `IZoomVideoSDK` object joins or creates a session. It takes a `ZoomVideoSDKSessionContext` carrying the session name, the user name and a JWT token, and it returns an `IZoomVideoSDKSession*`:

```cpp
ZoomVideoSDKSessionContext ctx;
ctx.sessionName = "my-session";
ctx.userName = "Bot";
ctx.token = "jwt-token";

IZoomVideoSDKSession* session = video_sdk_obj->joinSession(ctx);
```

The `"jwt-token"` string stands in for her real token. The returned session object then gives her access to the users in the session and to its details.